How many options were inventoried, and how many of them are security-relevant? How many enforcement points were analyzed out of all those found? How many connections in the interaction map, option pairs and triples were examined, and how many known combinations were recorded as covered? How many findings fall under each class and consequence, and what is each one's minimal-set size? Answering these with numbers, not adjectives, is how results are measured in the Configuration Interaction Audit of the Claude Security plugin for Claude Code.